The write-spec skill in Anthropic's product-management plugin ends its product requirements document (PRD) with Open Questions and Timeline Considerations. Open Questions lists what is still unresolved, and each item is tagged with who needs to answer it: engineering, design, legal or data. Timeline Considerations covers hard deadlines, dependencies and phasing.